**Shoppers who leave, and customers who go quiet**

The marketing coordinator at an online bicycle parts store has three gaps. New subscribers hear nothing after joining, shoppers leave items in their carts without buying, and past customers have stopped ordering. He also owes his manager a monthly newsletter and a spring sale email.

Poptin's Email Marketing Skills - Automations.app, a Claude marketplace plugin, has skills for each of these. They map welcome flows for people who just joined, abandoned cart flows for shoppers who left before paying, and win-back flows for customers who lapsed. A flow here is a planned sequence of emails. The skills also draft newsletters and promotions, which covers the two pieces he has to write. To decide who gets which message, he can use the skills that group subscribers by behavior, such as separating recent buyers from people who no longer order.